**Q: I need my own rules for what happens after a Claude API refusal. If I hand-roll the retry on another model, do I have to pay to write the cache twice?**

Not if you redeem fallback credit, which is how a self-written retry avoids paying for a second cache write.

Writing your own retry is the right approach when you need custom logic. The cost is that the work falls to you: your code detects `stop_reason` set to `refusal`, discards partial output, sends the request to another model, and redeems the credit. If you have Resumable Messages turned on, a refusal can return a token for resuming on another model, and it replaces the fallback credit token. Without a need for custom logic, consider server-side or client-side fallback, both in beta.